**Who can manage Claude's Slack settings through an API**

Only a Claude Enterprise organization can look up and configure Claude's Slack channel and workspace records programmatically. A developer planning such an integration should confirm the organization type first, and should note that the interface has beta status, identified by the header value `experimental-claude-tag-2026-10-21`. The beta interface carrying that header and that Enterprise-only restriction is the Claude Tag API.